"Trim the prompt and it'll feel snappier," says the product lead of a bicycle-repair help tool that calls the Claude API. The developer suspects that most of the wait lies elsewhere in the task and is tempted to skip the suggestion and start a full audit.

Claude API latency optimization handles this by trying the proposed idea first. A shorter prompt can be timed cheaply on one request shape, with the current and changed versions interleaved in the same run, from a client that sees what production sees, with the cache warm.

The test may reveal that the time is spent somewhere the idea cannot reach. The developer should then show that with a measured number, such as the seconds the trim saved set beside the seconds the whole task takes, instead of arguing from a hunch. A difference inside the run-to-run noise is reported as "can't tell".